A university coding club president has under an hour to fill and wants a contest with a clear winner, where members learn by tuning an agent's setup.

"Agent Battle" is a 45-minute competition from Anthropic's Code with Claude workshops, stored in the `agent-battle/` folder of the anthropics/cwc-workshops repository. Each competitor configures a Claude Managed Agent that drives a local game bot over MCP (Model Context Protocol). The configuration covers four things: the system prompt, the skills, the MCP servers and the model.

Scoring has two rules. The agent with the most diamonds wins, and the fewest tokens breaks ties. If two club members finish with the same diamond count, the one whose agent used fewer tokens takes the higher place.